`ImageRun` places a picture inside a Paragraph in the `docx` JavaScript library. According to the `docx-js.md` tutorial in the resume-generator demo of anthropics/claude-agent-sdk-demos, its `type` parameter is required and must be png, jpg, jpeg, gif, bmp or svg. It also takes `data`, a `transformation` with width, height and rotation (in degrees), and `altText`, whose `title`, `description` and `name` fields are all required.

```javascript
new ImageRun({
  type: "png",
  data: fs.readFileSync("image.png"),
  transformation: { width: 200, height: 150, rotation: 0 },
  altText: { title: "Logo", description: "Company logo", name: "Name" }
})
```